**Q: I'm new to AWS and a bit lost. A teammate's config has `anthropic.claude-haiku-4-5`, while mine has a much longer name starting with `global.` for what should be the same model. Did one of us make a typo?**

Probably neither of you did, because Claude Haiku 4.5 has two Amazon Bedrock model IDs, and the right one depends on how you reach the model:

| Where you call it | Model ID |
| :---- | :---- |
| Amazon Bedrock | `anthropic.claude-haiku-4-5` |
| Amazon Bedrock's `bedrock-runtime` endpoint | `global.anthropic.claude-haiku-4-5-20251001-v1:0` |

The `bedrock-runtime` endpoint is the one with the InvokeModel and Converse APIs. Code that calls either of those should use the long ID. Your teammate's short ID is the one for the main Amazon Bedrock offering. Check which route each application uses, then match the ID to it.